Whether a scheduled deployment in Claude Managed Agents (beta) runs in a self-hosted or a cloud environment affects which resources it can take. With a self-hosted environment, memory stores are allowed. If the recurring sessions need files or a GitHub repository attached, the deployment has to target a cloud environment, which is a requirement for resources of type `github_repository` and `file`.